To take back location access that was granted earlier, or to be asked again the next time the calendar is needed, a user of Claude for iOS changes the access level for that permission. Choosing "Never" removes it, while "While Using App" and "Ask next time" are the two levels to switch between. Location, Calendar, and Reminders can each be adjusted this way whenever the user wants, by opening the device's settings, going to Settings > Claude and tapping the permission.